# Planning checklist: before a workflow depends on a Claude Code MCP skill

An MCP skill is a skill served by an MCP server and named `<server>:<skill>`, such as `docs:pdf`. Several ways of running Claude Code don't support these skills, so test a planned workflow against each item before building on one.

- [ ] **The workflow avoids `claude -p`, GitHub Actions, and the Agent SDK.** MCP skills aren't supported in any of the three, so a script, CI job, or SDK agent built on them cannot use `docs:pdf`.

- [ ] **If it uses `claude remote-control` server mode, three conditions hold.** The plan is neither Team nor Enterprise, Claude Code is v2.1.349 or later, and you started the session at claude.ai/code or in the Desktop or mobile app. Missing any one of them means MCP skills aren't supported.

- [ ] **If it runs in the Desktop app, the server is a supported kind.** Skills don't come through from servers in `claude_desktop_config.json` or from Desktop extensions. They also don't come from claude.ai connectors in SSH and WSL sessions.

- [ ] **If someone needs the skill from a phone or browser, an interactive terminal session is available.** Connect to that session over Remote Control and ask Claude to use the skill. Starting with Claude Code v2.1.332, sending the skill's command also works:

```text
/docs:pdf report.pdf
```

The second and fourth items describe different setups. A Team plan member is excluded from MCP skills in `claude remote-control` server mode, while the fourth item concerns reaching the MCP skills of an interactive terminal session.